**Why a fifth clarifying message can be expensive**

Suppose a developer asks a coding agent to "clean up the parser," then adds the goal two messages later and a constraint about the public interface after that. Ambiguous, underspecified requests delivered progressively like this tend to lower token efficiency on Claude Sonnet 5, and sometimes performance drops too. The remedy is to move all of that detail into the first human turn: what should be done, why, and within which limits. A complete opening request can help the model work more autonomously and intelligently with less added token usage.